# How to delegate a task to a Claude Code cloud session

A cloud session is a Claude Code session that runs on cloud infrastructure and works on code in a GitHub repository. These steps follow one task from start to pull request.

1. **Open a starting point.** Use Claude Code on the web at claude.ai/code, Claude Desktop or Claude Mobile. From a terminal, run `claude --cloud`.
2. **Select the repository and describe the task.** Choose the GitHub repository and state what you want done. Claude carries out the task in the cloud without your active supervision.
3. **Let the environment come up.** Claude Code creates an isolated virtual machine for the session and clones the repository into it. Common development tools and language ecosystems are already configured on that machine.
4. **Leave or watch.** After Claude has begun working, you can leave the page completely and the task keeps going. With the environment ready, Claude reads the code, makes changes, writes tests and runs commands to verify what it did. If you would rather stay, the web interface shows progress and lets you give guidance when it is needed.
5. **Wait for the notification.** On completion, Claude pushes its changes to a new branch in your GitHub repository and you are notified.
6. **Review and open the pull request.** Look through the changes, then create a pull request directly from the interface. It holds all of Claude's work, ready for your review and for any further changes you want to add.